**Documents that benefit from added chunk context**

Technical documents, reports and academic papers are strong candidates for extra context on each indexed chunk. The same holds for any document whose sections relate to one another in complex ways, whose passages rely on concepts defined in another part, or whose structure must be understood for retrieval to be accurate. For material like this, the technique to consider in a retrieval-augmented generation (RAG) pipeline built with Claude is contextual retrieval.